**How to write a listener for the email-agent demo (TypeScript)**

In the email-agent demo of the anthropics/claude-agent-sdk-demos repository, a listener is a TypeScript file that reacts to email events. These steps produce one that uses only mailbox operations and a notification.

1. Create the file. The demo's example listener, the Finance Email Labeler, lives at `agent/custom_scripts/listeners/finance-email-labeler.ts`.

2. Export an async function named `handler`. It takes the message as `email: Email` and a `context: ListenerContext`, the object through which the listener acts. The example listener reads `email.messageId`, `email.from`, `email.subject` and `email.body`.

3. Call the email operations on `context`. Five of them take only an `emailId` string: `archiveEmail`, `starEmail`, `unstarEmail`, `markAsRead` and `markAsUnread`. The other two, `addLabel` and `removeLabel`, take an `emailId` string and a `label` string. All seven return `Promise<void>`.

4. Send a notification if one is wanted. The method is `notify(message: string, options?: NotifyOptions)`, which also returns `Promise<void>`. Its second argument is optional.

```typescript
export async function handler(email: Email, context: ListenerContext) {
  await context.addLabel(email.messageId, "Finance");
  await context.starEmail(email.messageId);
  await context.notify(`Labeled: ${email.subject}`);
}
```

This short handler labels and stars every message it is given, so a real listener would wrap the calls in a condition based on the sender, subject or body.

5. Save the file and keep editing. Listeners hot-reload during development, which means that they reload when the file changes.